The "Ship Your First Managed Agent" workshop on Claude Managed Agents offers four optional changes that a learner can request from the coding agent after a part passes. For Part 1, `prompts/commander.md` controls what the commander is told. For Part 2, `prompts/investigator.md` controls how an investigator is briefed and what it hands back. For Part 3, `memory-seed/*.md` holds what the team already knows. For Part 4, `skills/postmortem-report/SKILL.md` sets what the postmortem must contain and how it should look. The learner does not edit these files by hand.